A sales manager at a solar installer wants follow-up reminders for his team created automatically in HubSpot and marked done once the work is finished. His engineer needs to know which fields describe a to-do item.

In HubSpot these are `tasks` objects. The hubspot plugin of anthropics/claude-tag-plugins lists their key properties as `hs_task_subject`, `hs_task_body`, `hs_task_status`, `hs_task_priority`, `hs_task_type` and `hs_timestamp`. The status takes values such as `NOT_STARTED` and `COMPLETED`. A create request to `POST /crm/v3/objects/tasks` must include `hs_timestamp`, as ISO-8601 or epoch milliseconds:

```json
{
  "properties": {
    "hs_task_subject": "Send roof survey",
    "hs_task_status": "NOT_STARTED",
    "hs_timestamp": "2025-05-12T09:00:00Z"
  }
}
```

To close the task, the engineer sends `PATCH /crm/v3/objects/tasks/{id}` with a `properties` body that sets `hs_task_status` to `COMPLETED`.